Skills on the Claude API come in two kinds, pre-built Agent Skills from Anthropic and custom Skills that you author, and a request treats them identically. For each one, list its `type` and `skill_id` in `container.skills`. The request must also include the code execution tool. That tool's container is the place where Skills run, so Skills cannot be used through the API without it.